A logistics developer hopes to save money by trimming old history from a parcel-tracking agent. Its runs last five or six turns and return small JSON results.

Context editing (edits that clear tool uses or prior thinking) and compaction are beta Claude API features passed through `context_management`. Both are most effective in conversations that outgrow the context window, so they will not cut this bill. In the Claude Cookbook's cost eval (August 9, 2026, Sonnet at medium effort), the loop peaked near 15K. That is below the 100K default tool-clearing trigger and the 50K compaction floor, and six turns carried too little thinking for thinking clearing to matter. Cost stayed near $0.050 per task. The context editing test passed these Python arguments to `client.beta.messages.create`:

```python
betas=["context-management-2025-06-27"],
context_management={"edits": [
    {"type": "clear_thinking_20251015"},
    {"type": "clear_tool_uses_20250919"},
]},
```